The `tres-report-analyzer` skill belongs to the TRES Finance plugin for Claude Code and analyzes report exports that TRES Finance produces as XLSX files. Its third step, titled "Present findings", governs how Claude writes up the results. The skill tells Claude to keep the summary concise, giving the reason that "the user wants insights, not a data dump." It also fixes the opening: the response starts with a single line that says what the report is and which period it covers.